**Comparing only the fields you set (Claude Managed Agents)**

A field-by-field comparison limited to the values you set is the way to tell whether a Claude Managed Agents agent needs an update. The restriction exists because a read of the agent can hold fields and defaults that you never sent. Those extras differ from your local definition without meaning that anything you configured has changed, so leave them out of the check.